A research preview install of a Claude Enterprise MCP tunnel can be overwritten with nothing to stop it. This can happen when the deployment goes through Argo CD, or when output from `helm template` is applied, and the install being named still runs Helm chart 2. Find out which version that install is on before going further. The rule behind the check is that chart 3 is never deployed over a research preview chart 2 install.